**Both plugin lists in a Claude Tag Bundle event are empty, so nothing changed and I can skip it?**

Don't skip it before checking `plugin_ids_incomplete`. On the Activity Feed event `ccr_agent_proxy_profile_updated`, that field is `true` when `plugin_ids_added` and `plugin_ids_removed` might leave plugins out, as in these cases:

- A list was cut at 100 plugins.
- An entry removed from the Bundle wasn't a valid plugin ID.
- Your organization uses a customer-managed encryption key or couldn't be checked for one. Both lists can then be empty.

An event with no `plugin_ids_incomplete` value doesn't name the changed plugins at all. In either situation, read the Bundle's plugin list for its current contents. The Claude Tag API is in beta for Claude Enterprise organizations only.